**Q: Why doesn't the claude-tag-wif-gateway-sample just string-compare `aud` against my gateway URL? Seems simpler.**

Because of how the claim is shaped. In a Claude Tag identity token, the audience claim arrives on the wire as a JSON array holding one element, which is standard JWT, and not as a bare string. The sample code therefore relies on the library's audience check and does not compare the raw claim text. The Claude Tag documentation recommends the same approach. The value the library checks for is the audience you registered for your gateway, its public address, such as `https://gateway.example.com`.